# Design note: storing a team's release-notes procedure as a Claude skill

**Context.** Our team follows a fixed procedure for turning a list of changes into release notes. People need it in several places: in chats on claude.ai, at the command line, and while working in Microsoft 365.

**Options considered.** The first was a Project in the Claude apps. A Project holds background knowledge that is always loaded in that project's chats. The second was a skill, a directory whose `SKILL.md` file tells Claude when to activate it and which instructions to follow. A skill is a task-specific procedure that Claude loads when a request matches it.

**Decision.** We will write a skill, for three reasons.

1. The content is a procedure for one task. It should load when someone asks for release notes, and it does not need to be present in every chat.
2. Skills reach beyond claude.ai and the Claude desktop app. They can be created, installed, and invoked from the Claude Code CLI, and people can use their skills while working in the Microsoft 365 add-ins.
3. The format is open. Skills follow the Agent Skills specification, an open standard published at agentskills.io/specification. A skill written for Claude also works in other tools, provided those tools adopt the specification.

**Prerequisite.** In the Claude apps, skills run in Claude's code sandbox, so **Code execution and file creation** must be on.